# Deployment planner: matching model, platform and retention for async tools

Async tools let an application on the Claude Messages API acknowledge a slow tool call immediately and supply the outcome later. Work through three questions in order.

**1. Is the model supported?**

| Family | Model IDs |
| --- | --- |
| Fable | `claude-fable-5`, `claude-fable-5-1`, `claude-fable-5-2` |
| Mythos | `claude-mythos-5`, `claude-mythos-5-1`, `claude-mythos-5-2` |
| Opus | `claude-opus-4-8`, `claude-opus-5`, `claude-opus-5-5`, `claude-opus-5-6` |
| Sonnet | `claude-sonnet-5`, `claude-sonnet-5-5`, `claude-sonnet-5-6` |
| Haiku | `claude-haiku-5-5` |

**2. Does the platform carry the feature for that model?** The status is stable on the Claude API, Microsoft Foundry, Claude Platform on AWS, both the Anthropic managed and Google managed forms of Claude Models on Google Cloud, Amazon Bedrock, and Amazon Bedrock (bedrock-runtime). The last of these has two limits: requests must go through InvokeModel because Converse isn't supported, and AWS GovCloud is excluded.

Model coverage varies. The Claude API offers async tools on all fourteen models. Claude Platform on AWS has none of the three Mythos models for this feature. Amazon Bedrock lacks Claude Fable 5.2, Claude Mythos 5.2, Claude Opus 5.6 and Claude Sonnet 5.6, while bedrock-runtime includes those four and omits Claude Mythos 5.

**3. Will the conversation live on a message thread?** The feature is eligible for zero data retention (ZDR), subject to restrictions for Covered Models. When no thread is involved, async tools store nothing extra. A message thread is not ZDR eligible, and its retention governs the entire conversation, including calls that are still running.